Trying another model in one Claude Managed Agents session can move that session onto the workspace's default inference geo, even though the agent pins a geo. The pin lives in the agent's `model` object, which an `agent_with_overrides` `model` override replaces completely. To run the session in a chosen geo, the override's `model` object has to include `inference_geo`. The platform applies that value and checks it against the workspace's `allowed_inference_geos` when the session is created.